**Q: Does Enterprise Frontier Safeguards stack with HIPAA readiness or other Anthropic programs?**

Not with HIPAA readiness. An organization that has HIPAA readiness turned on can't get Enterprise Frontier Safeguards (EFS), the beta feature you set up in the Claude Console.

For Anthropic access programs, it depends on the program. Some can't be combined with EFS, so tell your Anthropic account team or Anthropic support which programs your organizations use. One pairing is explicitly allowed: you can use EFS together with the Cyber Verification Program. For any other program, raise it with the account team or support before assuming that the two work together.